**Prompt evaluations**

Prompt evaluations is the fourth of the five courses in anthropics/courses, the GitHub repository where Anthropic publishes its educational courses. It teaches how to write production prompt evaluations, whose purpose is to measure the quality of prompts. Anthropic's suggested order places it after Real world prompting and before the final course, Tool use.